**Reference card: where a setting lives in the Anthropic Python SDK**

Settings for Claude API requests in the Python `anthropic` package can be placed at two levels. A client-level setting is passed to the constructor. A call-level setting is passed to `with_options()`, which overrides the client's values for one call and leaves the client itself unchanged.

| Need | Setting | Example |
|---|---|---|
| One timeout figure | `timeout`, a float in seconds | `timeout=20.0` |
| Granular timeouts | `timeout`, an `anthropic.Timeout` | `anthropic.Timeout(60.0, read=5.0, write=10.0, connect=2.0)` |
| A different retry count | `max_retries` | `max_retries=5` |
| No retries | `max_retries` | `max_retries=0` |
| A workspace for a key not scoped to one | `default_headers` on the client | `{"anthropic-workspace-id": "wrkspc_..."}` |

The next snippet combines the two levels. The client carries a workspace ID, needed here because the key is not scoped to a single workspace, together with a 20-second timeout. One greeting to `claude-opus-5-6` then runs with a 5-second timeout and five retries.

```python
import anthropic

client = anthropic.Anthropic(
    default_headers={"anthropic-workspace-id": "wrkspc_..."},
    timeout=20.0,
)

client.with_options(timeout=5.0, max_retries=5).messages.create(
    model="claude-opus-5-6",
    max_tokens=1024,
    messages=[{"role": "user", "content": "Hello"}],
)
```

Later calls on `client` still have the 20-second timeout, since the values given to `with_options()` lasted for that one request. Both levels accept `max_retries`, so retries can be disabled for an entire client or for one call.